A developer may find that the wording of a skill or command says one thing while the reference code in anthropics/commerce-agents does another. In that case the code is the one to trust. This tiebreak, that the reference code is right wherever it disagrees with the plugin's text, comes from the README of Anthropic's commerce-builder plugin for Claude Code.